**`type` and `vault_id` in `BetaManagedAgentsDeletedVault`**

The `type` and `vault_id` fields of `BetaManagedAgentsDeletedVault` describe the outcome of deleting a vault through the Claude API. This object is the response of the beta Delete a Vault endpoint, `DELETE /v1/vaults/{vault_id}`. Its `type` always holds the fixed string `"vault_deleted"`. Its `vault_id` is a string with the unique ID of the deleted vault, in the `vlt_...` form.